Hana builds back-office software in C# for a publishing house. Her project is pinned to Anthropic.GoogleCloud 0.2.0, and a colleague has asked her to make organization-level API requests from the same codebase. She looks through the installed package, finds nothing for it, and starts sketching her own HTTP wrapper.

An upgrade is the first thing to try. The organization endpoint was added to Anthropic.GoogleCloud, the Google Cloud package of the Anthropic C# SDK, in version 0.3.0, released on 2026-10-20. Her pinned 0.2.0 dates from 2026-10-14, before that addition. The 0.3.0 release also switched the Google Cloud integration to the v1 endpoints, so moving to it brings both changes together. If Hana goes further, to version 1.0.0 of 2026-10-21, she should know that its support for API version 2026-10-21 was marked as a breaking change.